Recovering from tool errors was the piece that Genspark had been missing for an agent loop, a design where the model picks each next step itself. CTO Kay Zhu found it in early 2025 during a test at home: the model knew what alternative to try after a tool returned an error message, and it also knew which tools to call and when to stop. Genspark then rewrote its product around that behavior. The model in Zhu's test, according to Anthropic's customer story, was Claude Sonnet 3.7, at that time the newest Claude release.